Before a workshop, an instructor named Adaeze wants all twenty attendees to build the same Claude retrieval agent in the same environment. So far everyone installs whichever library versions they happen to get, and she would like one command to hand out.

She is teaching from the Claude Cookbook tutorial "Claude RAG agents with LangChain v1", published on March 14, 2024. It ran on Python 3.10.12 and pinned every prerequisite to an exact version in a single notebook cell:

```python
%pip install -qU \
langchain==0.1.11 \
langchain-core==0.1.30 \
langchain-community==0.0.27 \
langchain-anthropic==0.1.4 \
langchainhub==0.1.15 \
anthropic==0.19.1 \
voyageai==0.2.1 \
pinecone-client==3.1.0 \
datasets==2.16.1
```

These pins are the versions the tutorial used at publication. They cover five LangChain packages, the `anthropic` Python package, the Voyage AI and Pinecone clients, and Hugging Face's `datasets` library. Attendees can check their interpreter with `!python --version`.